Priya manages IT at a logistics firm. She keeps a spreadsheet of every time someone kicks off an analysis of how staff use Claude, and people often forget to add their row.

The Compliance API activity feed already records these runs. The analyses are Smart Reports. Each one is an aggregate analysis of the organization's usage over a date range, and it can optionally be scoped to one or more directory groups, to a directory attribute's values, or to product surfaces. When an organization admin triggers one, the feed logs a `claude_insights_report_triggered` activity. It logs the same activity when a delegate triggers one. A delegate is a member the organization allowed to run reports on a limited scope. Every such activity carries a required `report_id`, such as "insr_01HX...".

```
GET /v1/compliance/activities?activity_types[]=claude_insights_report_triggered
```

Priya keeps paging until `has_more` is `false`, because a page can hold fewer than `limit` activities while more remain.